A warehouse supervisor who speaks Portuguese at home and English at work installs Claude for Android and taps the microphone icon for the first time. Instead of listening right away, the app asks him to choose a language. He pauses, worried that picking one will lock him out of the other.

This prompt is the normal first step of dictation, the feature in Claude for iOS and Android that lets users speak prompts rather than type them. Selecting a preferred language is required on first use, and the choice is not permanent, since it can be changed later in Settings. He can pick English now for his shift notes. To switch afterwards, he taps his initials in the upper right corner, selects "Speech Input Language," and chooses Portuguese from the dropdown. Portuguese, like all non-English dictation languages, is in beta.